To get a triage assessment for a customer complaint such as a double subscription charge, a user of Anthropic's customer-support plugin types a slash command followed by the issue. The input does not have to be a formal ticket; a customer message or a short description also works, as these two documented examples show:

```
/ticket-triage "I was charged twice for my subscription this month"
/ticket-triage Feature request: they want to export reports as PDF
```

Both follow the usage pattern `/ticket-triage <ticket text, customer message, or issue description>`, which runs the ticket-triage skill.